To check that new credentials work, a developer on a hiking-trail chatbot writes a smoke test that calls every endpoint once. One step sends a placeholder reply to a real case about flagged messages.

That step should come out of the test. On Claude Models on Google Cloud (Anthropic managed), the call belongs to the Safety Cases API, and responding to a Safety Case closes it:

```
POST /v1/compliance/review/cases/{id}/respond
```

The IAM permission behind it is `complianceReviewCases.update`. The name suggests an ordinary edit, but responding is the one route it authorizes. Of the three predefined roles, only `roles/claude.admin` includes it, and it applies to every workspace in the organization.

A read makes a safer check. `GET /v1/compliance/review/cases` needs `complianceReviewCases.list`, a read-only permission that the same role includes. The `respond` call belongs where the final answer is ready to send.